**Avoiding broad codebase scans in Claude Code**

Broad scanning of a project is what Claude Code does after a loose request like "improve this codebase". Those reads add context, and more context means more tokens. To have Claude open only a few files, state exactly what should change and where, as in "add input validation to the login function in auth.ts". This habit of writing specific prompts is one of the strategies for reducing Claude Code token usage.